# Annotated script: mirroring a Claude Tag Bundle's GitHub access in Python

A dashboard can keep a local copy of the repositories in a Claude Tag Bundle by applying Activity Feed events. The Claude Tag API is in beta and limited to Claude Enterprise organizations, and events exist only for periods when the Compliance API is on.

The event `ccr_agent_proxy_profile_updated` has a `github_access_changes` field with one item for each GitHub organization whose access changed. This function applies one item and reports whether the Bundle's repository lists need a fresh read.

```python
def apply_item(item, write_ids, read_only_ids):
    write_ids |= set(item.get("repo_ids_added") or [])
    write_ids -= set(item.get("repo_ids_removed") or [])
    read_only_ids |= set(item.get("read_only_repo_ids_added") or [])
    read_only_ids -= set(item.get("read_only_repo_ids_removed") or [])

    modes = (item.get("previous_access_mode"), item.get("access_mode"))
    return bool(
        item.get("repos_truncated")
        or item.get("read_only_repo_ids_truncated")
        or "all" in modes
    )
```

**Why IDs.** `repos_added` and `repos_removed` give names of repositories that gained or lost write access, but a name can be out of date. A removed repository may also have no name in the event. That happens when the change came through the API and the organization stores data outside the US, and when the organization uses, might use, or couldn't be checked for a customer-managed encryption key.

**Why two sets.** Repositories that became or stopped being read-only have their own ID fields, apart from write access.

**Why two truncation checks.** `repos_truncated` is `true` when a long write access list was cut, and `read_only_repo_ids_truncated` does the same for read-only changes.

**Why the mode check.** Adding or removing an `owner/*` entry yields an item that lists no write access gains or losses. `access_mode` and `previous_access_mode` carry that change, with `all` meaning `owner/*`.